A value like `"mcp__Claude_Code_iOS_Simulator__control"` in Claude Code telemetry follows the `mcp__<server>__<tool>` pattern and tells you which Claude Desktop tool a simulator call reached; it sits in `sdk_host.tool_name`. On the same record, `"ios"` in `sdk_host.device_platform` marks an iOS Simulator tool call, `"sdk_host"` fills `event_origin`, and `"ccd_session"` fills `event_origin_server`. Timing and ordering come from `event.timestamp` (ISO 8601) and the per-process counter `event.sequence`, alongside every standard attribute. This OpenTelemetry record is the mobile simulator action event, `claude_code.host.mobile_simulator.action`, which requires Claude Code v2.1.213 or later.